# How to host a Claude Desktop plugin marketplace at a URL

Claude Desktop v1.32352.0 (2026-08-17) added a way to distribute plugins without git on users' devices. The managed key `allowedPluginMarketplaces` gained the `source` value `url`. It and the two related additions below were beta in that release.

1. **Publish the files.** Package each plugin as a zip archive and host a `marketplace.json` manifest for them. The app fetches over HTTPS.
2. **Point to the manifest.** Set `source` to `url` and put the manifest address in `url`. Leave out `repo`, `ref` and `path`, since they do not apply to this source.
3. **Pin the manifest.** Compute the SHA-256 of the exact `marketplace.json` you serve and enter it as the string `manifestSha256`. The app refuses a served manifest with a different digest, so the value has to be updated whenever the file's contents change. It is required when `installationPreference` is `auto_install` or `required`.
4. **Choose a credential.** `credentialKind` listed four values: `anonymous`, `userGit`, `credentialHelper` and `inferenceCredential`. The last was new in this release and is meant for `url` marketplaces hosted on the same origin as the inference gateway. With it, fetches carry the bearer credential that the app already sends to the gateway for inference.

For a local file or a bootstrap remote configuration, the entry goes in `plugins.marketplaces`. This example uses the v1.32352.0 shape and assumes the gateway's origin is `https://gateway.example.com`:

```json
{
  "plugins": {
    "marketplaces": [
      {
        "source": "url",
        "url": "https://gateway.example.com/plugins/marketplace.json",
        "manifestSha256": "<SHA-256 of marketplace.json>",
        "credentialKind": "inferenceCredential"
      }
    ]
  }
}
```